**Less uncertainty, same directory**

The interval on a promising variant of a Claude-powered app is too wide to tell it apart from the baseline. A fresh round directory is unnecessary in `/claude-api hillclimb`, since the report recalculates from the rows it finds each time it is rebuilt. Run additional reps for the variant and, to keep things fair, for the baseline too, then rebuild the report. The new rows are appended to each one's existing `results.jsonl`.